**"It worked in testing" doesn't clear a feature for PHI**

An error-free Claude API call from a HIPAA-enabled organization isn't evidence that the feature may carry protected health information (PHI). Coverage is established by reading. The feature eligibility table shows whether each listed feature is eligible for HIPAA readiness. The HIPAA Implementation Guide (`trust.anthropic.com/resources`) shows covered features with configuration and compliance requirements. The PHI handling guidelines matter for features that limit where PHI can appear. The official word on coverage is the organization's signed Business Associate Agreement (BAA), and all of these checks come before sending PHI.